**`scheduledTasksEnabled`**

`scheduledTasksEnabled` is the configuration key that turns scheduled tasks on or off in the Claude and Code tabs of Claude Desktop on third-party (3P). Scheduled tasks are prompts that users save with a schedule. The key also controls reminders, which Claude can set from version 20.12914.0 to resume work in a task later. With the key set to `false`, Claude can't set reminders, and reminders that are waiting aren't sent.